**js-bridge-patterns.md (Zoom plugin, Android)**

`js-bridge-patterns.md` is an Android example file in the virtual-agent skill of the Zoom plugin, a partner-built Claude plugin for planning, building and debugging Zoom integrations. It lives in Anthropic's knowledge-work-plugins repository at `partner-built/zoom-plugin/skills/virtual-agent/android/examples/js-bridge-patterns.md`. Under the title "Android JS Bridge Patterns", the file covers three patterns. The first injects a native bridge, meaning JavaScript handlers in a WebView that call Android-side methods. The second relays support handoffs to Android code. The third governs URLs, setting which links open in-app and which open in the system browser. The first two patterns come with Kotlin code, and the third is a short list of guidance.